**Q: Isn't a server-side prompt overkill? I can type "Convert report.pdf to markdown" and Claude does it.**

That one-line request does work fine, so a prompt isn't required to get the conversion done. The difference is in the quality of the result. A Model Context Protocol (MCP) server can define a prompt, which is a pre-written instruction template, and its author can make that prompt detailed and test it thoroughly. A prompt like that covers edge cases and gives specific formatting instructions, and it might also cast Claude as a document conversion specialist.

You will probably get much better results from the tested prompt than from the one-liner. Since the server supplies it, you don't have to write the long version yourself.